Two similar names appear in code that asks Claude for a response matching a JSON schema. The convenience spelling, which certain Claude SDK methods such as `.parse()` take, is `output_format`. At the level of the Messages API itself, including direct `messages.create()` calls, the response format is set by the canonical parameter, a `format` field nested inside `output_config` and written `output_config.format`.